**Q: New to agents here. If I want to track how long Claude has been silent during tool calls, what exactly counts as "silent"?**

A step is silent when it gives the user nothing to read. Anthropic's Python example for the Claude API requests `thinking={"type": "adaptive", "display": "updates"}` (beta header `thinking-display-updates-2026-08-18`), so thinking text is a progress update. A non-empty `text` block or a non-empty `thinking` block therefore means Claude spoke. Speaking zeroes two counters: `quiet_steps`, the run of silent steps, and `reminders`, the nudges sent so far. Silence adds 1 to `quiet_steps`.

```python
spoke = False
for block in response.content:
    match block.type:
        case "text" if block.text:
            spoke = True
        case "thinking" if block.thinking:
            spoke = True

if spoke:
    quiet_steps = reminders = 0
else:
    quiet_steps += 1
```